**Q: Our finance team lives in reconciliation reports. I believe the Cashfree connector for Claude has tools for generating those. Correct?**

Correct. The Cashfree connector for Claude includes generate_recon_report, and its Claude marketplace listing names reconciliation reports among the merchant dashboard data that Claude can access. Three other reporting tools are listed with it: generate_summary_report, get_report_status and download_report. Judging by the names, two of the four generate a report, one gets a report's status and one downloads a report. The listing provides the names alone and does not describe report formats or the inputs that each tool takes.